Cost accounting in `/claude-api hillclimb`, the loop that improves a Claude-powered app against a fixed eval, is expected to include retry attempts. If the eval runner reruns a failed case, each additional attempt should be visible in the cost figures and not silently absorbed. The point comes up during the flow's first step, while confirming that a runnable eval exists, together with the question of which attempt's grade, transcript and `usage` are saved in the results.